**I came across the name Shippy while reading about Blank Metal. That's one of Anthropic's products, isn't it?**

No. Shippy is the internal platform of Blank Metal, an AI-native engineering firm founded in 2025 that helps enterprises take AI from pilot to production. The link to Anthropic is that Shippy is powered by Claude. In a Claude customer Q&A, Blank Metal's Chief Revenue Officer Elli Rader explained its value this way: "Powered by Claude, Shippy lets us take on work that would normally be well beyond a team our size." That team numbers 30 people. Rader also said Shippy is where the firm tests almost all of the Claude updates that arrive nearly every week.